**Q: I figured wording only changes the tone of Claude's reply. The reasoning underneath is the same either way, right?**

A: No. Claude Academy's AI Fluency for Scientists (beta) teaches that how you ask changes how the AI arrives at its answer. Its example, given without naming a model version: asked to pick a number between 1 and 10, Claude predicts the likeliest answer, often 7. Asked to make a small random number generator and use it, Claude writes a program, runs it and reports the result. When an answer matters, ask in a form that lets you validate how Claude got there, such as one that shows the underlying assumptions it is making.